Beekeepers keep one running chat per hive in an inspection journal built on `claude-sonnet-5-6`. After a bug edited old messages, the developer flipped a global switch that sent `"drop_block"`, patched the bug, and flipped the switch off. Older hive chats failed again with "bound to a different conversation".

The Claude API doesn't store `thinking.block_binding.prefix_mismatch_behavior` between requests. The value `"drop_block"`, which discards thinking blocks that fail preserved thinking's prefix check, counts only for the request that carries it. Patching the code also left the saved histories untouched, so they still hold the edit.

The remedy is a per-conversation flag saved next to each affected hive chat. Whenever such a chat loads, the app sends `"drop_block"` with `type` set to `"adaptive"` and the beta header `anthropic-beta: thinking-binding-controls-2026-08-01`. Dropping can cost more, and the app can stop once the invalid blocks are out of that history.